**Application steps of the `research-agent` Dockerfile**

The Dockerfile for `research-agent`, the Python Claude Agent SDK image in the "Hosting your agent" cookbook, finishes with six steps. It copies the requirements file and installs dependencies without pip's cache, adds the agent code and utilities, adds three hosting files, and finally marks the entrypoint script executable and creates an empty `hosting/__init__.py`.

```dockerfile
COPY hosting/requirements.txt ./hosting/requirements.txt
RUN pip install --no-cache-dir -r hosting/requirements.txt
COPY research_agent/ ./research_agent/
COPY utils/ ./utils/
COPY hosting/server.py hosting/run_once.py hosting/entrypoint.sh ./hosting/
RUN chmod +x hosting/entrypoint.sh && touch hosting/__init__.py
```